**Q: Can I swap Claude Code's search engine for another provider?**

You can use another provider by adding a tool for it. The built-in WebSearch tool in Claude Code runs its queries against Anthropic's web search backend. To search through a different provider, add an MCP server that exposes a search tool. MCP servers are how you add custom tools to Claude Code by connecting external servers, and a search tool is one such custom tool.

Once the server is connected, run `/mcp` in your session to see the exact names of its tools.